**Keeping memory history past the 30-day mark**

A team that wants to look back several months at how an agent's memory evolved cannot count on the store to hold all of it. In Claude Managed Agents memory stores, the beta feature that persists agent information across sessions, earlier snapshots might be removed once 30 days have passed. To keep a longer record, copy those snapshots out through the API while they are retained. They are the memory versions (`memver_...`), exposed in the Python SDK under `client.beta.memory_stores.memory_versions`.